Claude Fable 5.2's fast mode applies to Messages API requests. Four platforms offer it: the Claude API, Claude Models on Google Cloud (Anthropic managed), Claude Models on Google Cloud (Google managed), and Claude in Microsoft Foundry. Foundry adds two conditions. The deployment must be one hosted on Anthropic, and fast mode there has a model ID of its own, `claude-fable-5-2-fast`. The Claude API ID for the model itself is `claude-fable-5-2`.